Having once lost his commands by overriding a default folder, Jonas hesitates before adding a second skills directory and an extra hooks file to his mobile team's Claude Code plugin. He fears the existing ones will stop loading.

They won't, because these manifest keys don't replace anything. The `skills` key adds to its default location: Claude Code still scans `skills/`, and the directories he lists load alongside it. The `hooks`, `mcpServers` and `lspServers` keys merge. For those, the default file loads first, and whatever `plugin.json` declares is merged into it.

```json
{
  "name": "mobile-tools",
  "skills": ["./extra-skills/"],
  "hooks": ["./config/extra-hooks.json"]
}
```

With this manifest Jonas gets both skill directories, plus `hooks/hooks.json` combined with the extra file. For MCP and LSP servers, the defaults are `.mcp.json` and `.lsp.json`, and a server name declared later replaces an earlier one.